A contract drafting tool has two independent modules. One adjusts the effort level through a system message with empty content, and the other adds written style instructions. Each passed its tests alone, yet a request fails when both write at the very start of `messages`, the effort change first and the style note second.

The Claude Messages API evaluates consecutive `role: "system"` messages as one group. If any member carries content (`text`, `tool_addition` or `tool_removal` blocks), the placement rules for content apply to the whole run. The effort-only message could come first by itself, but the style note beside it makes the group subject to the stricter rules.

The group must directly follow a `user` turn or an `assistant` turn ending in a server tool result, and precede an `assistant` turn or end the array. For opening instructions, the style note belongs in the top-level `system` field.